**What "seat limit" means on each Claude plan**

The seat limit is the point at which people using a Claude organization's invite link stop being added and their requests go to an admin. Its definition varies:

- **Self-serve Team plans:** the maximum number of seats the plan allows, not the number purchased.
- **Sales-assisted plans and plans purchased through AWS Marketplace:** the number of seats purchased.
- **Self-serve Enterprise plans:** no seat limit once the plan is purchased.